Claude Desktop on AWS, Google Cloud, and Microsoft Foundry lets IT teams keep inference inside their own environment across products, as Anthropic announced on June 22, 2026. It can be deployed organization-wide with per-user single sign-on (SSO), policy templates for mobile device management (MDM), an offline installer option, and a Microsoft 365 (M365) connector that can run entirely on the device.